Four choices go to the user when a legal research tool comes back with little on a regime: a broader query, another research tool, a web search, or marking the issue unverified and stopping. Anything found by web search carries the tag `[web search — verify]` and should be checked against the issuing authority before reliance. Claude opens the message with the result count and the tool's name, and accepting weaker sources is a lawyer's call. This procedure belongs to the aia-generation skill in Anthropic's claude-for-legal AI governance plugin, ai-governance-legal.